Code that expects to read a Slack token or a Notion key back out of a Claude Managed Agents (beta) API response will not find it there. Values supplied for a vault credential are sensitive and never come back in responses. The fields affected are `secret_value`, `client_secret`, `refresh_token`, `access_token` and `token`, all of which are write-only.